A developer maintaining a newsroom's research assistant finds its Claude API requests failing with `organization_mcp_servers_disabled`. An organization admin has turned off **Allow access to the MCP connector** in the Claude Console, which blocks `mcp_servers`, the beta parameter that connects the Messages API to remote Model Context Protocol (MCP) servers. The assistant still needs its archive-search tools.

That setting has no effect on MCP clients that developers run themselves. He can manage the MCP connection in his own code and use the Anthropic SDK's client-side MCP helpers, which convert between MCP types and Claude API types. In Python, he installs `anthropic[mcp]` (3.10 or later), lists tools with `await mcp_client.list_tools()` on his own MCP session, wraps each with `async_mcp_tool(tool, mcp_client)`, and passes them to `client.beta.messages.tool_runner()`. The Rust SDK doesn't have these helpers.